**Size limit on tool payloads in session transcripts?**

*Sizing a database column for Compliance API data. Is the cap per transcript?*

The cap applies per item. By default, each `tool_use` input (the arguments of a tool call) is truncated to 10,000 bytes, and so is each `text` entry inside a `tool_result` (what the tool sent back). On request, the limit goes up to about 1 MiB for each of them. Local sessions on users' machines and remote sessions in the cloud follow identical rules here. Size the column for 10,000 bytes per item if you keep the default, or for roughly 1 MiB if you ask for the larger limit, and remember that anything longer is still cut.